To give Claude something to retrieve from, the Claude Cookbook's February 2024 Pinecone retrieval-augmented generation notebook works with more than 10,000 Amazon product descriptions. Lines that raise `SyntaxError` or `ValueError` during parsing are dropped, and the remaining records become a pandas DataFrame named `df`. The strings sent for embedding are taken from its `text` column:

```python
descriptions = df["text"].tolist()
```

The data arrives as a JSONL file called `amazon-products.jsonl`, which the Python notebook fetches with `wget`:

```python
!wget https://www-cdn.anthropic.com/48affa556a5af1de657d426bcc1506cdf7e2f68e/amazon-products.jsonl
```